**Q: A colleague told me CREparser Lease Abstraction has close to twenty tools, with some for saving and exporting. Does that check out?**

It does. The Claude marketplace listing for CREparser Lease Abstraction shows 19 tools in total. Five of them have names that refer to templates, reviews, export or the account:

```
lease_save_template
lease_save_review
lease_load_review
lease_export
lease_account
```

Two begin with `lease_save_`, one naming a template and one naming a review, and `lease_load_review` sits alongside `lease_save_review`. The other 14 of the 19 include tools such as `lease_read_pdf`, `lease_search_text`, `lease_show_abstract`, `loi_validate` and `consent_show`. The listing gives each tool's name but doesn't describe what arguments it takes or which formats `lease_export` produces.